The clinical-trial-protocol-skill is a Claude Code skill kept in Anthropic's GitHub repository anthropics/healthcare, at `plugins/healthcare/skills/clinical-trial-protocol/SKILL.md`. It generates clinical trial protocols for medical devices or drugs, and it is built on a modular, waypoint-based architecture, where waypoints are the files that hold its analysis data. According to its README, the output is preliminary only. It does not constitute official FDA or IRB determination or approval, and it does not substitute for professional biostatistician review, FDA Pre-Submission meetings or legal review.